Members of an organization can be allowed to have Claude look up one-time sign-in codes and present them for approval in its browsers. An admin who wants to see how that permission changed can call `GET /v1/compliance/activities` in the Claude Compliance API and read the `updates` array of each `ClaudeOrganizationSettingsUpdated` activity. The old and new values are boolean or null, and the entry to look for has the type `browser_sign_in_code_lookup_enabled`:

```json
{
  "type": "browser_sign_in_code_lookup_enabled",
  "current_value": true,
  "previous_value": false
}
```